The IT coordinator at a public library system, Gerald, looks after patron computers of many ages. A few still open web pages in Internet Explorer. He asks whether staff could guide patrons through the catalog by viewing their browser live on every machine.

The answer depends on the browser. According to the zoom-cobrowse-sdk skill, part of the partner-built Zoom plugin in anthropics/knowledge-work-plugins, the Zoom Cobrowse SDK has these platform requirements:

| Browser | Support |
|---|---|
| Chrome | 80+ |
| Firefox | 78+ |
| Safari | 14+ |
| Edge | 80+ |
| Internet Explorer | Not supported |

Gerald can compare each computer's browser version with those minimums. The machines on Internet Explorer would have to use one of the four supported browsers, at or above the listed version, before a patron could share a session.